File management, data processing and automation of repetitive tasks are three example uses that one Claude plugin marketplace listing gives for its extension. Behind those uses are tools that let Claude move through directories, read what a file contains, create a new file or change one that already exists. The listing that makes this claim belongs to Filesystem, the extension that connects Claude to a user's local files.